**How to rebrand the S&P Global tear-sheet skill for a firm**

The Financial Tear Sheet Generator, a skill in the partner-built S&P Global plugin of Anthropic's anthropics/financial-services repository, draws live S&P Capital IQ data via the Kensho LLM-ready API MCP server and turns it into audience-specific Word documents. Its Style Configuration is described as a set of sensible defaults that a firm can modify for its own brand.

**Step 1: Review the palette.** Swapping colors is one of the common changes. The defaults are:

| Role | Color |
|---|---|
| Primary (banner background, section header text) | #1F3864 |
| Accent (signature section highlights) | #2E75B6 |
| Table header row fill | #D6E4F0 |
| Alternating row fill | #F2F2F2 |
| Table borders | #CCCCCC |
| Banner text | #FFFFFF |

**Step 2: Choose a font.** Arial is the default family. The skill notes that Calibri is standard at many banks.

**Step 3: Check the sizes.** They are expressed in half-points for docx-js, the library that builds the Word file, so each size value is twice the point size. The company name is 18pt bold (size 36), section headers are 11pt bold (size 22), body text is 9pt (size 18), table text is 8.5pt (size 17), and the footer is 7pt italic (size 14).

**Step 4: Look for overrides.** Per-template typography overrides live in the Formatting Notes of each reference file.

**Step 5: Update the disclaimer text.** This is the third customization the skill names as common.

**Step 6: Confirm the page setup.** The default is US Letter portrait with 0.75-inch margins, written as 1080 DXA on all sides.